`tool_result` blocks have a specific job when a Claude API harness appends file content to keep preserved thinking intact. Any file or stored memory that the user wouldn't expect Claude to trust must arrive inside one and nowhere else. The rule covers the first version of the content as well as later updates, so such a file never starts out in the opening message. A file that the user does expect Claude to follow has more room: it can be placed in a user message.